Is the material already loaded before the request goes out, or must it be looked up mid-conversation? A recipe app that ran its own search first, or kept cached hits, can place them straight in the user message. A travel assistant that fetches content at runtime has a custom tool hand the hits back in a tool result, which is dynamic RAG (Retrieval-Augmented Generation). Either way, on the Claude Messages API the citable content travels as `search_result` blocks.